# Worked Example: From Tool Metrics to Recommendations

The sample Claude Code Productivity Report in the anthropics/claude-code-monitoring-guide repository shows how measurements can lead to actions. Its numbers are sample data, so the recommendations demonstrate a way of reasoning and are not findings about real teams.

**The inputs.** The usage metrics part reports how use was spread across five Claude Code tools (Edit, MultiEdit, Write, Read and Bash), together with session count, average session duration, and tool acceptance rate. Acceptance is 78% overall and is broken out for Edit, MultiEdit and Write.

**Case 1: high acceptance, low usage.** MultiEdit has a 92% acceptance rate but a usage count of 128, against 356 for Edit. The report calls this underutilization and recommends training: a 30-minute workshop on complex editing scenarios where MultiEdit excels.

**Case 2: lower acceptance.** Write is accepted 65% of the time, below Edit's 81% and MultiEdit's 92%. The report takes this to suggest room for improvement in prompt engineering and recommends optimizing Write tool prompts.

**Case 3: cost control.** The cost analysis part lists total input tokens (3,245,670, costing $32.46) and total output tokens (2,156,780, costing $70.99). Those two amounts add up to the total cost of $103.45, and a cost-per-issue line closes the list. On spending, the report recommends cost guardrails: alerts for sessions exceeding 5,000 tokens, set up to identify potential optimization opportunities.